Before a portfolio meeting, a biotech executive asks how much reading a trial forecast will take and whether she must get through a statistics chapter first. Reports from Anthropic's clinical-trial-forecast skill, in the anthropics/life-sciences GitHub repository, follow a fixed order set by the skill's report style guide. A short Summary comes first, then a single narrative, then an appendix. After those come only the simulation model's parameter table and a short Methods note. The whole report runs about 6–9k words, and that count includes tables. She will not find separate analytical chapters, a separate analysis essay or a methods primer, because the guide allows none of them. The guide also asks that everything be kept crisp, with bullets where possible.